**Ever since we turned on query redaction, some requests through our Agent Proxy come back with a 400. They worked fine last week! What changed?**

With `SELF_HOSTED_AGENT_PROXY_REDACT_QUERY_KEYS` in use, the self-hosted Agent Proxy rejects certain badly encoded queries. A raw `;` or `#` beside a listed parameter gets a 400, and the fix is to have your tools send `;` as `%3B` and `#` as `%23`. A broken percent escape also draws a 400 in two places: in the name of any parameter, listed or not, and in the value of a listed parameter. Look at the failing URLs for those patterns.